Film crews need tomorrow's call sheet within seconds of a schedule change. A production-management tool generates it with Claude Opus 4.7 on its most economical setting, but the parking and catering parts sometimes go missing.

That setting is `low`, a level of the `effort` parameter, which controls how many tokens Claude spends. On Claude Opus 4.7, `low` is efficient but best for short, scoped tasks. For a task with multiple sections, pair it with an explicit checklist. Raising effort is the usual fix for shallow reasoning. If latency forces it to stay low, add targeted guidance, as this Python SDK request does:

```python
client = anthropic.Anthropic()

response = client.messages.create(
    model="claude-opus-4-7",
    max_tokens=4096,
    messages=[{
        "role": "user",
        "content": "Write the call sheet. Include: 1. Call times 2. Locations "
                   "3. Parking 4. Catering. This task involves multistep "
                   "reasoning. Think carefully before responding.",
    }],
    output_config={"effort": "low"},
)
```